**Tracing a Claude activity to a network and a device**

*Investigating an event in Microsoft Sentinel. Can a Compliance API activity tell me where it came from and what client sent it?*

Often, through three fields on the `Activity` object. Join `actor.ip_address` to network, VPN and endpoint logs. Join `actor.user_agent` to endpoint and device inventory; it also reflects the client app that made the request. Use `created_at` for time-window correlation with any other data. The joins work the same way in Splunk, Datadog, Cribl or a similar SIEM (security information and event management system).

Branch on `actor.type` before reading the first two. Some actor types, such as `anthropic_actor` and `scim_directory_sync_actor`, carry neither an IP address nor a user agent.